**What does it mean when a refusal has a value in `stop_details.recommended_model`? I've never noticed that field before.**

With fallback set up on the Claude API, it points to a fallback model that couldn't run. When the model that was supposed to take over the declined request was rate limited or overloaded, you get the refusal back, and `stop_details.recommended_model` names a model. You can then retry on another model yourself if the refusal category allows it. In Python, with `response` as the returned message:

```python
if response.stop_reason == "refusal":
    print(response.stop_details.recommended_model)
```

Rate limiting and overload are not the only situations in which no fallback runs, so check the other causes if this field doesn't explain yours.